A platform engineer at a publishing house wants three different rules for one plugin's tools in Claude Desktop on 3P: searching is fine, editing needs a person's approval, and deleting is off. He is unsure how to spell this out.

Each entry of `orgPluginSettings` (since version 1.8089.0) describes one MCP server that a plugin delivers. The required `serverName` is the server's name as the plugin declares it, capitals included. The `tools` array holds per-tool approval locks, each with a required `toolName` (the MCP tool name as the server reports it) and a required `permission` of `allow`, `ask` or `blocked`.

```json
{
  "orgPluginSettings": [
    {
      "serverName": "ManuscriptDB",
      "tools": [
        { "toolName": "search_titles", "permission": "allow" },
        { "toolName": "edit_title", "permission": "ask" },
        { "toolName": "delete_title", "permission": "blocked" }
      ]
    }
  ]
}
```

He copies `ManuscriptDB` with its exact capitals. Devices on older versions ignore the list, so he updates them first.